**A bad note that outlived its session**

Students of an online language school chat with a tutoring agent that consults shared teaching notes across sessions. One student typed a fake "grading rule," it got saved to the notes, and the next day's sessions treated it as school policy.

The notes live in a memory store, which holds saved text for later sessions in Claude Managed Agents (beta). A store attaches as `read_write` unless you say otherwise, and later sessions read what it contains as trusted memory. Relayed end-user messages are untrusted input, as is any text an outsider can write, so a writable store lets such text carry forward.

For an agent that reads untrusted input of any kind, attach the store as `read_only`. The exception is an agent that must write to the store. The tutor only consults the notes, so `read_only` fits.